Is one good signature enough? A developer at an online auction marketplace stops at the first one that checks out on the log summary just downloaded.

For the Access Transparency transparency log (beta), that summary is a checkpoint, and a newly fetched one needs a valid signature from every required key. The required set starts with the keys that Anthropic's Published key fingerprints table lists as signing on the date of the fetch, regardless of what the API's key set contains. Then:

* A key whose algorithm the verifier does not support is left out.
* Before February 12, 2027, the ML-DSA-65 key is left out as well.
* On the switch date of a planned rotation, the verifier requires either the old ECDSA key or the new one, whichever the checkpoint names.

The auction checker has to loop over this whole set.